Someone who spends the day in a terminal, a Slack workspace, a spreadsheet or a browser can reach Claude from that environment. Anthropic offers specialized tools that meet people where they work: Claude Code, Claude Cowork, Claude Tag, Claude Design, Claude for Microsoft 365 and Claude in Chrome. When the job is broader, such as researching a topic, writing, analyzing information or creating files, the fitting choice is Claude.ai, available on the web and as desktop and mobile apps.